Priyanka's tutoring app built one request object with version 0.1.0 of the Anthropic C# SDK and edited it before every call. After an update, those edits stopped working. She had also written her own timer to give up on calls that hung. Version 0.2.0 (2025-11-05) accounts for both points. It made models immutable, a breaking change; here "models" means the SDK's data objects, which can no longer be changed once created, not Claude models. Priyanka should create a new object with the values each call needs. The same release added request timeout support, which can replace her timer. It also added a response validation option, support for option modification, and the ability to clear thinking in context management.